# Troubleshooting unexpected retries and dropped connections in the Anthropic Python SDK

**Symptom: one call in your code produces three requests to the Claude API.**
This matches the default retry policy. The Anthropic Python SDK makes the original attempt plus as many as two retries after a connection error, a timeout, a 5xx server error, or a 408 Request Timeout, 409 Conflict or 429 Too Many Requests response.

**Symptom: a 5xx response was not retried, or a status outside that list was.**
Look for an `x-should-retry` header on the response. Its `true` or `false` value takes priority over the status code in the SDK's retry decision.

**Symptom: the delay between attempts varies.**
The `retry-after` header tells the SDK how long to pause. The alternative it uses is a short exponential backoff, meaning a wait that grows across attempts.

**Symptom: a long non-streaming request fails or times out, and nothing comes back from Anthropic.**
The network may be closing the connection. Some networks drop connections after they have been idle for a certain period. Check whether the request sets a large `max_tokens` without streaming, a combination to avoid, and consider moving the call to the streaming Messages API.

**Symptom: idle disconnects began after the client was given its own HTTP client.**
The SDK sets a TCP socket keep-alive option to soften the impact of idle connection timeouts on some networks. Passing a custom `http_client` option to the client can override that setting, so review how the custom client is configured.